**First day with Claude in Go. I just want to show the user whatever Claude wrote and skip the other blocks. What's the idiom?**

Range over `resp.Content`, convert each block with `AsAny()`, and use a checked type assertion for `anthropic.TextBlock`:

```go
for _, block := range resp.Content {
    if text, ok := block.AsAny().(anthropic.TextBlock); ok {
        fmt.Println(text.Text)
    }
}
```

The `AsAny()` step is required. In the Claude Go SDK each element is a `ContentBlockUnion`, a flattened struct covering the block types rather than the concrete variant itself, and `AsAny()` hands you the actual variant. For blocks that aren't text, such as tool calls, `ok` is false and they are passed over. A manual tool loop does this printing after appending the reply to its history.